Users of a hotel chain's internal developer chatbot stare at a frozen conversation for four minutes whenever it runs tests, because the backend holds back the tool's answer until the run ends.

Async tools on the Claude Messages API remove that stall. The application starts the job and immediately answers the call, in the next `user` message, with a running result, which is a `tool_result` whose `status` is `"running"`:

```json
{ "role": "user", "content": [
  { "type": "tool_result", "tool_use_id": "toolu_01", "content": "Started job 12. The tests are still running.", "status": "running" }
] }
```

That status leaves the call open. Meanwhile a supporting model (Claude Opus 4.8 or newer, such as `claude-opus-5-6`) can call other tools or talk to the user, and the real outcome follows later.

The request must declare `{ "type": "wait_20261101", "name": "wait" }` in `tools`, and the call must target a custom tool. For a tool that returns in seconds, an ordinary result is simpler, since a later result usually costs another request and response.